A tool handler for the Anthropic Go SDK's `toolrunner` package is the function that executes a tool when Claude requests it. Its parameters are a `context.Context` and the tool's input struct, and its results are an `anthropic.BetaToolResultBlockParamContentUnion` and an `error`. Text output goes in the union's `OfText` field as a pointer to `anthropic.BetaTextBlockParam`.

```go
type GetWeatherInput struct {
	City string `json:"city"`
}

handler := func(ctx context.Context, input GetWeatherInput) (anthropic.BetaToolResultBlockParamContentUnion, error) {
	return anthropic.BetaToolResultBlockParamContentUnion{
		OfText: &anthropic.BetaTextBlockParam{
			Text: fmt.Sprintf("Weather in %s: 72°F, sunny", input.City),
		},
	}, nil
}
```